Refunds at a concert-ticketing startup should wait for a manager's click, but Claude's refund tool already runs through the SDK tool runner (beta), which calls functions automatically.

For human approval with the Claude API, use a manual agentic loop and gate inline before calling the function. Staying on the runner means an SDK-specific gate:

- **TypeScript** (`runner.pushMessages`) and **PHP** (`$runner->pushMessages`): taking over stops the function only if a `tool_result` is pushed for every call.
- **Java**: `runner.setNextParams(...)` stops it.
- **Ruby**: `runner.feed_messages` inside `each_message` stops it, but `max_iterations` doesn't count those turns, so count them yourself.
- **Python**: `runner.append_messages` doesn't stop it. A `break` does, leaving the call pending, so call `runner.close()` first.
- **C#**: `runner.PushMessages(...)` doesn't stop it. Gate in `Run` and return a "user declined" result.
- **Go**: `AppendMessages` doesn't take over, so gate in the tool's handler.